Some pages in a webcomic archive are already online, while new ones exist only as files on the artist's disk. A Python indexing script should send either kind to Claude, and its developer needs a way to say which kind each picture is.

The Claude API handles this with the `type` field inside an image block's `source`. An image block is a content block with `"type": "image"` in a user message. Its `source.type` takes one of these values, each with its own companion fields:

- `"base64"` for inline data, accompanied by `media_type` and `data`
- `"url"` for a hosted image, accompanied by `url`

```python
new_page = {"type": "image", "source": {
    "type": "base64", "media_type": "image/png", "data": image_data}}

online_page = {"type": "image", "source": {
    "type": "url", "url": "https://example.com/image.png"}}
```

Here `image_data` is the file encoded as a base64 string. Either block goes into the `content` list of a message passed to `client.messages.create`.